# Troubleshooting: a Claude Code subagent doesn't follow `/effort`

**Symptom.** You picked an effort level in a Claude Code session with `/effort`, or started it with `--effort`, and a subagent (a helper with its own context window) doesn't run at that level.

**Inspect the subagent.** Run `/tasks`, which in Claude Code v2.1.242 or later names the model on the subagent's row and adds the effort level set for that subagent, if there is one.

**Cause 1: the subagent uses another model.** The session's level reaches only a subagent on the same model as the main conversation. If the conversation runs on Opus and the definition says `model: haiku`, the level from `/effort` or `--effort` doesn't apply.

**Cause 2: the definition sets its own level.** A subagent with an `effort` field runs at that level instead of the session's.

**Cause 3: an earlier source supplied the level.** The session level is the last resort. For a subagent that has no `effort` field and received no `effort` parameter, Claude Code takes the first match among these sources. It looks at `CLAUDE_CODE_EFFORT_LEVEL` first. Next comes the `effort` set for the subagent that spawned this one, or a level that holds only for the current turn, as a skill's `effort` does. Third is `CLAUDE_CODE_SUBAGENT_EFFORT`. Forks, forked skills and agent team teammates are exceptions to this order.

**Fix.** Add or edit the `effort` field in the subagent's definition to give it a level of its own. Check `CLAUDE_CODE_EFFORT_LEVEL` as well, because when that variable is set it wins over the field.